`runner.AllStreaming(ctx)` sits at the top of the Go pattern for Claude's streaming tool runner (beta), where `runner` comes from `NewToolRunnerStreaming`. An inner range reads events, both ranges check `err`, and a type switch on `event.AsAny()` separates content block deltas from the message stop event.

```go
for events, err := range runner.AllStreaming(ctx) {
	if err != nil {
		log.Fatal(err)
	}
	for event, err := range events {
		if err != nil {
			log.Fatal(err)
		}
		switch eventVariant := event.AsAny().(type) {
		case anthropic.BetaRawContentBlockDeltaEvent:
			switch deltaVariant := eventVariant.Delta.AsAny().(type) {
			case anthropic.BetaTextDelta:
				fmt.Print(deltaVariant.Text)
			}
		case anthropic.BetaRawMessageStopEvent:
			fmt.Println()
		}
	}
}
```